`disable_parallel_tool_use` is an optional boolean inside the `tool_choice` object of the Claude Messages API. For the `auto` and `any` types it defaults to `false`. Setting it to `true` has a different effect for each: with `auto` the model outputs at most one tool use, and with `any` it outputs exactly one. The `tool` type accepts the field as well.

```json
{"tool_choice": {"type": "auto", "disable_parallel_tool_use": true}}
```